**One request, two beta names**

Of all the calls a developer makes to give an agent grant-based MCP access in self-hosted Claude Managed Agents, a single one needs an extra beta: the call that adds the `wag` credential to a vault. Passing only the extra name to the `ant` CLI would push out the default, `managed-agents-2026-04-01`, so the flag is written as `--beta managed-agents-2026-04-01,self-hosted-2026-12-01`. The extra name is `self-hosted-2026-12-01`, and the feature being set up is workload authorization grants, currently in beta.